**Why a long foreground sleep is blocked on Bedrock, Vertex or Foundry**

A long foreground sleep that Claude Code blocks on Foundry, Vertex or Bedrock traces back to October 23, 2026. Release 2.1.310 extended that block to those three platforms and to sessions that have nonessential traffic or telemetry disabled. The block was reported together with two additions for exactly the same environments, namely plugin monitors and the Monitor tool.